**Q: Which tools come with the Adobe CX Enterprise Coworker plugin? Exact names, please.**

The Claude marketplace listing for Adobe CX Enterprise Coworker shows nine tools:

```
ask_aep_agent
core_set_sandbox
core_set_dataview
core_set_sub_org
core_switch_org
core_list_sandboxes
core_list_dataviews
core_list_orgs
core_list_sub_orgs
```

Only `ask_aep_agent` lacks the `core_` prefix. Among the other eight, three names begin with `core_set_`: `core_set_sandbox`, `core_set_dataview` and `core_set_sub_org`. Four begin with `core_list_`: `core_list_sandboxes`, `core_list_dataviews`, `core_list_orgs` and `core_list_sub_orgs`. The remaining one is `core_switch_org`, the only name that contains "switch". The `set` and `switch` names end in a singular noun, while the `list` names end in a plural.